**Q: A teammate saved a token in our Claude Managed Agents vault months ago and nobody remembers the value. Which call returns it?**

None does. Credentials in Claude Managed Agents vaults are write-only: you put a value in with `vaults.credentials.create()`, and you can't read it back out afterward.

A vault holds credentials for the platform to use on a session's behalf. MCP credentials are matched to their servers by URL, and `environment_variable` credentials are substituted at egress while the sandbox sees a placeholder. Having the agent print an `environment_variable` credential therefore won't reveal the key either. If you need the token's value for something else, you'll have to get it from somewhere other than the vault.